**Q: I told Claude to count to 10 and stop at "5". I expected the output to end with 5, but it ended with "4, ". What happened?**

The string that triggers the stop is left out of the output. A stop sequence is a string, sent in the `stop_sequences` list, that ends Claude's response as soon as it is generated. The Claude Academy course on Claude with Google Cloud's Vertex AI shows this case in Python with its helpers `add_user_message` (adds a user message to the list) and `chat` (sends the request):

```python
messages = []
add_user_message(messages, "Count from 1 to 10")
answer = chat(messages, stop_sequences=["5"])
```

The result in the course is `"1, 2, 3, 4, "`. It ends right before the "5", so the comma and space that preceded it remain.